**Q: My script reads `keys_written` and `keys_deleted` from team memory events to list which entries changed, but I never get anything. Is this a bug?**

It isn't a bug. In the `claude_code_team_memory_updated` activity of the Claude Compliance API feed (`GET /v1/compliance/activities`), the arrays `keys_written` and `keys_deleted` are withdrawn and never populated. The `repo` field is withdrawn in the same way, so it won't tell you a repository either.

Switch your script to the count fields. `keys_written_count` is the number of Claude Code team memory entries created or updated, and `keys_deleted_count` is the number of entries removed. Both are optional numbers that can be null. They tell you how many entries changed, while the names of the entries aren't available from the withdrawn arrays.